**I added some sites so Claude can fetch web pages in Chat on Claude Desktop 3P. That doesn't affect the code sandbox, does it?**

It does. In Chat in Claude Desktop on third-party (3P), web fetch and the advanced file analysis sandbox (the local VM where Claude runs code against attachments) use the same `allowedEgressHosts` list. A host you list for web fetch is therefore open to sandbox commands too, unless its entry opens the host to web fetch alone. This holds in Claude Desktop 2.42304.0 or later, the versions with sandbox network access.

By default those commands run with no approval prompt and can upload anything the sandbox can read to a listed host. Adding `"Bash"` to `disabledBuiltinTools` keeps web fetch and turns off sandbox commands, along with shell commands in tasks and Code sessions.